How should context be structured for an AI model, when should important material go at the very start, and when is it time to begin fresh? Answers to these questions come from understanding the context window, the fixed-size workspace that the model attends to. Claude Academy's AI Capabilities and Limitations course calls this property Working Memory and connects it to the 4D framework, where Working Memory is what Description acts on.